**The risk in `all_messages_and_system`**

`input_tagging: all_messages_and_system` has the Claude apps gateway tag the system prompt along with every message for an Amazon Bedrock guardrail. With the system prompt tagged, a filter that flags Claude Code's own system prompt can block requests. Amazon Bedrock's guidance for the prompt attacks filter is to tag user input so that the system prompt is excluded. The `input_tagging` key requires Claude Code v2.1.316 or later on the gateway server.